**`enabledPlugins` and `extraKnownMarketplaces`**

`enabledPlugins` is the Claude Code setting that turns individual plugins on or off per scope. `extraKnownMarketplaces` registers plugin marketplaces for a repository or an organization. Both keys have the scope `Any file`, so they are allowed in the user, project, and local settings files and in the managed settings that an organization deploys.